**Q: I'm new to estimating. We send questions on an RFQ, the customer never writes back, and then what does Claude's manufacturing intake skill do with it?**

After a configurable interval with no reply, the customer-inquiry-intake skill in the Claude for Manufacturing plugin surfaces the inquiry as stale. It attaches the provisional bid/no-bid recommendation and the questions that are still open, so you have what you need to choose. The purpose is a deliberate decision by the estimator: either quote the job with exclusions, or drop it on purpose. One case is exempt. An inquiry that has already been declined is never surfaced as stale.